**How Montgomery County Food Bank automated donor stewardship with Claude**

A Claude customer case study describes two ways that Montgomery County Food Bank, a Texas nonprofit, handled donor stewardship with Claude. One produced individual thank-you messages, and the other scheduled follow-up after a first gift.

**Method 1: a thank-you skill in Claude for Outlook**

President and CEO Scott Burns built a donor thank-you skill, and the food bank used Claude skills to reduce email composition time while still personalizing messages to key large donors. Burns's routine had four steps:

1. He entered the donor's name, the gift amount and the date of the first gift.
2. Claude drafted a personalized message in about a minute.
3. He read the draft once.
4. He sent it.

**Method 2: a first-gift workflow built in Claude Cowork**

Jay Martin, Marketing and Communications Manager, left a Claude Cowork session running one evening. He came back to a finished workflow in which a donor's first gift triggers four contacts:

1. A thank-you goes out.
2. A survey follows at one week.
3. An invitation to give monthly follows at three months.
4. An anniversary note follows at one year.

By Martin's estimate, building the workflow by hand would have taken about a day. “Claude lowers the barrier between a good idea and not enough time,” he said.

Martin also summed up the effect on a small staff: “If you want your team of five to feel like a team of 15, use Claude. It allows more focused and precise work.”